Every time the launch timeline shifts, Aisha exports a new version and posts it, and her marketing channel now holds five links that people keep mixing up. An interactive page from Claude Tag fits her problem. Claude Tag is Claude working in a team's workspace threads, and an interactive page is one of the forms its replies can take. Aisha tags Claude and asks for the timeline as an interactive page. Anyone with access to the channel can open it. When a date moves, she replies in the thread with the change, for example "move the press briefing to the following week," and the same link updates. Colleagues who saved the original link see the revised page, with no new link to circulate.